After letting Claude check her branch and repair the bugs, Elena disliked the repairs and ran `/rewind` in Claude Code. One file went back to its earlier state, but three others kept the new edits.

She had run `/code-review --fix` in her terminal, where the review runs in the background. A background review applies its `--fix` edits outside the session's checkpoints, the saved states that `/rewind` returns to. Afterward, `/rewind` restores only the files Claude had already edited in her conversation, which explains the one file that reverted. The review's edits to other files stay, and Elena has to revert those with git.

A review that runs in the foreground behaves differently. It edits the working tree during her own turn, so `/rewind` restores its edits as usual.